One person's yes should not authorize a browser action for someone else. With the beta browser toolset in Anthropic's TypeScript and Python SDKs, that means a toolset per user, each with an approval callable that begins with nothing granted:

```typescript
const browserA = new MyBrowser(backendA, { confirm: makeConfirm(), urlPolicy });
const browserB = new MyBrowser(backendB, { confirm: makeConfirm(), urlPolicy });
```

`MyBrowser` is your driver class and `urlPolicy` your URL check. The separation comes from `makeConfirm()` (Python: `make_confirm()`), your own factory, which declares the approval set within its body and so produces a new one on each call.